**Q: I assumed the "completed" export event in the Compliance API meant someone had downloaded the file. Is that right?**

Those are two separate events. `org_data_export_completed` only says that the organization data export was completed. The retrieval of the file shows up as its own activity, `org_data_export_accessed`, which records that the organization data export file was accessed or downloaded via a signed URL. When you query GET `/v1/compliance/activities` to learn whether the exported file was fetched, `org_data_export_accessed` is the type to look for. The entry includes an `actor` and can include a `created_at` string, along with an optional `export_type` that names the data set that was downloaded.